**I'm new to legal tech. Why wouldn't any general AI model be good enough for a law firm?**

Anthropic's customer story about the legal technology company Legora argues that legal work demands a precision most AI models can't deliver. It says law firms adopting AI often discover three problems with general-purpose models: they struggle with specialized legal terminology, they miss critical nuances in contracts, and they fail to adapt when regulations change. Effective legal AI, in the story's account, has to meet the exacting standards of legal professionals. That means understanding context across hundreds of pages, catching the details that determine case outcomes, and maintaining absolute accuracy.